**Q: I'm new to this. When previewing a TRES Finance rollup rule, which of the date and interval settings can I leave off?**

The dates can be left off, but the interval should not be. The tres-rollup-review skill in the TRES Finance plugin for Claude Code tells Claude always to pass `$interval` to the `subTransactionRollupRulePreview` query, set to the candidate rule's own interval, either `DAY` or `MONTH`. The interval governs how the boundary of the eligibility window is normalized, so a MONTH rule and a DAY rule over the same data can return different counts. `startDate` and `endDate` are optional values in `YYYY-MM-DD` format, and they are omitted when the preview should cover the rule's full unbounded range.